**Jane Street and the path to working research agents**

Jane Street is a global trading firm. It builds the models, strategies and systems that price and trade a wide range of financial instruments, and Anthropic's customer case study "Frontier intelligence a trading firm can trust" says that the firm's edge depends on the quality and speed of its quantitative research.

The firm wanted AI agents that could complete research tasks on their own across large datasets. According to the case study, Jane Street's developers struggled for years to build such agents, and their early attempts were frustrating and inconsistent.

The picture changed as models became more capable and reliable. The case study marks the adoption of Claude 3.7 Sonnet as the turning point. With that model, Jane Street saw a step-change in how its agents performed on long, multi-step tasks: an agent could carry a task from start to finish without stopping partway through and without needing rework.

Adoption then built on itself from one release to the next. Anthropic reports that AI use accelerated across Jane Street with each successive model generation, as teams built AI into their daily work in three areas: research, engineering and design. The case study describes Claude as now deployed "nearly wall-to-wall" across the organization.